**Decision guide: does Claude Code 2.1.287 affect your existing configuration?**

Claude Code 2.1.287 changed how some existing settings and rules play out, even if nobody edits them. Find the conditions that match your setup.

**If you drop or mask `prompt` in OpenTelemetry data:** apply the same treatment to `prompt_text`. The release added that field to the `user_prompt` event as a copy of `prompt`, for backends that nest dotted keys (anthropics/claude-code#70763).

**If you allow the whole `Bash` tool by rule, or use a hook that allows commands:** expect a prompt for shell writes to the Anthropic profile store or the host credentials file. Claude Code's file tools refuse those files outright, and from 2.1.287 whole-tool `Bash` allow rules and allowing hooks prompt for such writes and do not run them.

**If an MCP server's config contains this setting:**

```
alwaysLoad: false
```

then all of that server's tools are deferred behind tool search as of 2.1.287.

**If you have chosen an effort level:** it survives an automatic model switch that follows a flagged message. The release changed these switches to keep the current effort level instead of the new model's default.

Of these four, the telemetry field is the one that comes with an instruction to act, and only where `prompt` is already being dropped or masked. The other three describe behavior that applies once the version is installed.